An IT administrator at a large retailer ran a Claude Code pilot on Claude for Teams with one product group. The rollout now covers many departments, and he needs to give people different permissions according to their roles.

Claude for Enterprise is the plan that provides this. On top of what Claude for Teams offers (collaboration features, admin tools, SSO, billing management and server-managed settings for organization-wide Claude Code configuration), Enterprise has three additions: domain capture, role-based permissions and compliance API access. It is best for larger organizations with security and compliance requirements, while Teams is best for smaller teams that need a quick start. Members still get Claude Code and Claude on the web with a single subscription and no infrastructure setup. To arrange Enterprise pricing, he contacts Anthropic sales.